A law student writing a seminar paper asks why capable software sometimes failed to win over company lawyers. Anthropic's case study on Wordsmith, a builder of AI-powered legal technology for in-house legal teams, names one cause: data privacy concerns, especially in the European Union, created additional barriers to adoption. Legal teams needed three things. They needed absolute clarity on data handling, they needed jurisdiction controls, and they needed the ability to provide detailed security documentation to their own clients. The case study says that without these guarantees, adoption remained impossible regardless of technical capabilities. For the paper, the student can cite this as the case study's account: in its telling, a tool's performance could not make up for missing guarantees about data.